`streamStream()`, `events->send()`, `foreach` and `$stream->close()` are the four steps of a Claude Managed Agents turn in the PHP SDK (beta namespace), and they run in that order. The first opens the server-sent events (SSE) stream, the second posts the `user.message`, the loop reads events, and `close()` ends the stream. Swapping the first two can lose events, because a stream delivers only what occurs after it opens.

```php
$streamingClient = new GuzzleHttp\Client(['stream' => true]);
$stream = $client->beta->sessions->events->streamStream(
    $session->id,
    requestOptions: ['transporter' => $streamingClient],
);
$client->beta->sessions->events->send(
    $session->id,
    events: [['type' => 'user.message', 'content' => [['type' => 'text', 'text' => 'Review the auth module']]]],
);
foreach ($stream as $event) {
    // handle $event; break when the turn ends
}
$stream->close();
```